Dana, a policy analyst at a federal agency, has been drafting briefing memos with Claude Desktop for a month. One morning she wonders which Claude model is actually writing her replies, and whether a different one might suit the longer memo she has to finish by Friday.

In Claude Desktop on Claude for Government, the model picker answers both questions. It displays the Claude model that is currently responding to her, and it is also where she chooses another one. To switch, she opens the picker and selects a different entry.

The list she finds there is not universal. It reflects the seat tier her organization assigned to her, so she chooses among the models that tier allows.